Mapping a Security posture attestation event to table columns means knowing where each piece of information sits in the Activity Feed of Anthropic's Compliance API. The attestation's value is in `status` and its end date in `review_date`. The security control, the kind of change, and the earlier value are in `control`, `action`, and `previous_status`. All five are strings. They accompany standard Activity object fields such as `actor`, `created_at`, `id`, `type`, `organization_id`, and `organization_uuid` on the `org_security_control_attestation_updated` type.